**I'm wrapping a large API as an MCP server. Will the MCP Server Dev plugin make me expose every single action as its own tool?**

Not necessarily. One tool for each action is one of two tool-design patterns that `build-mcp-server`, the core skill of the MCP Server Dev plugin for Claude, selects between. It calls that pattern one-tool-per-action. The alternative is search+execute, the pattern intended for large APIs like yours. The skill makes this selection in the third phase of its five-phase workflow for building an MCP (Model Context Protocol) server, after it has looked at your use case and recommended a deployment model.